**Q: We track Zoom minutes for users spread across several continents. I planned to keep every join and leave timestamp in UTC. Good call?**

Yes, that matches the advice in the Zoom plugin's Minutes Calculation for Billing guide. Among its best practices for accurate tracking it lists "Account for time zones: Store all times in UTC." The recommendation covers all times you record while tracking usage minutes, so join, leave, start and end timestamps belong in UTC wherever the participants are located.

The time-zone rule is one of four accuracy practices in that guide. The other three are using webhooks for real-time tracking instead of periodic API polling, handling reconnections, and deduplicating participants who rejoin.